**The GLib main loop in the Zoom plugin's Linux Meeting SDK example**

The GLib main loop is what `main()` runs in the C++ example from the Zoom plugin's guide to the Zoom Meeting SDK for Linux. Before starting it, `main()` calls two functions the example defines itself: `InitMeetingSDK()`, which initializes the SDK, and `AuthMeetingSDK()`, which authenticates with a JWT. It then creates the loop with `g_main_loop_new`, registers a timeout callback with `g_timeout_add`, and enters `g_main_loop_run`. The callback returns `TRUE` to keep running.

```cpp
#include <glib.h>

GMainLoop* loop;

gboolean timeout_callback(gpointer data) {
    return TRUE;  // Keep running
}

int main(int argc, char* argv[]) {
    InitMeetingSDK();
    AuthMeetingSDK();

    loop = g_main_loop_new(NULL, FALSE);
    g_timeout_add(1000, timeout_callback, loop);
    g_main_loop_run(loop);

    return 0;
}
```